**I was on Opus 5.6 in Claude Code, which I thought never runs at fast mode prices. Could I still end up paying them?**

Yes, there is a route to it. On the Anthropic API, including subscription plans, Opus 5.6 itself runs at standard speed even with fast mode switched on, because fast mode isn't generally available for it. After a flagged request, though, Claude Code can move your session off Opus 5.6 and onto a model that has fast mode, such as Opus 5. If fast mode is still on at that point, the turns that follow can be billed at fast mode pricing, which costs more per token than standard speed. Running `/fast off` turns fast mode off.